A team running a contract-drafting assistant pairs its main model with a second model that gives advice. After switching the main model from Claude Fable 5 to Claude Fable 5.2, every request fails with a 400 error, although the advising model, Claude Opus 5.5, was never touched.

The cause is a pairing rule in the advisor tool, which is in beta. The main model is called the executor, and the model it consults is the advisor. A Claude Fable 5.2 executor accepts only Claude Fable 5.2 or Claude Mythos 5.2 as its advisor. Other advisors that a Claude Fable 5 executor accepts, such as Claude Fable 5 and Claude Opus 5.5, return a 400 error.

To fix it, set the advisor's `model` to `claude-fable-5-2` or `claude-mythos-5-2` in the same change that updates the executor. A Claude Mythos 5.2 executor also needs one of those two models as its advisor.